Fan-out is the step in the Claude API's Python orchestration mode example where the Workflow tool starts several subagents in parallel. A thread pool bounds how many are active together:

```python
MAX_CONCURRENT = 10

with concurrent.futures.ThreadPoolExecutor(max_workers=MAX_CONCURRENT) as pool:
    results = list(pool.map(run_one, subtasks))
```

Each of those agents can execute bash commands that the model wrote, and the commands run on the host machine without a sandbox. Launch the example only from a directory, and inside an environment, that you are comfortable exposing to them.